**Get File Metadata (Claude API, beta)**

Get File Metadata is an endpoint of the Claude API that retrieves metadata about a file. It is called with the HTTP method GET on a path that ends in the file's ID:

```
GET /v1/files/{file_id}
```

The Claude API reference lists it among the beta files endpoints. A successful call answers with descriptive information about the one file named in the path, in the form of a `BetaFileMetadata` object.